**Q: The MCP server returned success for my `tasks/input_response`, so my answer was accepted. Why is the task still `input_required`?**

The success response only acknowledges receipt. In the persistent, Tasks-based workflow of Model Context Protocol SEP-2322 (Multi Round-Trip Requests, Final, created 2026-02-03), a well-formed `tasks/input_response` that lacks required information still gets a `JSONRPCResultResponse`:

```json
{
  "id": 4,
  "jsonrpc": "2.0",
  "result": {
    "_meta": {
      "io.modelcontextprotocol/related-task": {
        "taskId": "echo_dc792e24-01b5-4c0a-abcb-0559848ca3c5"
      }
    }
  }
}
```

The server does not proceed with the task, though, and leaves its status as `input_required`. Call `tasks/result` again and the server returns a new input request for the necessary information. This behavior is from the finalized SEP, and the current MCP specification is the authority on present requirements.